A case that a law clinic student has already found may since have been distinguished or limited. For that reason, when a student uploads existing research, Claude is instructed to add a `[VERIFY: ...]` flag telling the student to run the cited case through a citator to confirm it is good law. The same response, headed "From your research so far:", has a "You have:" summary and a "Gap:" line measured against the roadmap. This is Step 4, "Synthesize uploaded research (if any)", of the `research-start` skill in the legal-clinic plugin of Anthropic's claude-for-legal repository.